Searching a codebase for model IDs that end in `-4-20250514` would have found requests that stopped working on June 15, 2026. The Claude API answered all calls to `claude-opus-4-20250514` with an error, and the recommended replacement was Claude Opus 4.8. Calls to `claude-sonnet-4-20250514` failed too, with Claude Sonnet 4.6 as the recommended replacement. Those IDs identified Claude Opus 4 and Claude Sonnet 4, both retired that day.